**When to roll out a trimmed prompt or a new tool set**

A Claude API conversation in progress benefits from a steady configuration and append-only history, since altering the tools or rewriting earlier content can restart its prompt cache. That determines the timing for input reduction: apply it between conversations. A shorter prompt, deferred tools and efficient-access tools all need this care for one reason, which is that they are edits to the request's `system` or `tools` field.